A record-shop owner reads the document prepared before her anniversary poster and sees it return again and again to how carefully the piece must be made. She wonders whether the repetition is a slip.

It is a requirement of the canvas-design skill in Anthropic's anthropics/skills repository. The document is a design philosophy, the written aesthetic movement that the artwork later expresses, and one of the skill's critical guidelines is "Emphasize craftsmanship REPEATEDLY". The philosophy must stress multiple times that the final work should appear as though it took countless hours to create, was labored over with care, and comes from someone at the absolute top of their field. The skill calls this framing essential and suggests phrases to repeat: "meticulously crafted," "the product of deep expertise," "painstaking attention" and "master-level execution." Those are the kinds of phrases the skill means to appear more than once.